Import errors, uncaught exceptions and CSP (Content Security Policy) violations raised by an MCP-app widget do not show in the host's main console. They appear in a separate console that belongs to the widget's iframe. To see it in Claude Desktop, choose View → Toggle Developer Tools, go to the Console tab, and change the context dropdown in its top-left corner from "top" to the iframe. These are the debugging steps given in the iframe-sandbox reference of the `build-mcp-app` skill, in Anthropic's mcp-server-dev plugin.